**Q: I ran `claude plugin validate` on my Claude Code marketplace and got `plugins.i.source: Invalid input` (with my entry's position where the `i` is). No other detail. What is it complaining about?**

That error means the entry's `source` object didn't match any of the plugin source types Claude Code knows. The `source` is the part of a `marketplace.json` plugin entry that says where Claude Code fetches the plugin from.

Check three things. The type may not be a supported one. A supported type may be missing a required field or have one of the wrong type, like `github` without `repo`. An `npm` source may have `..` in its `package`. On versions before v2.1.285, a relative path missing its leading `./` also produced this message.